**Three ways to end a linked customer's connection**

Claude Platform OAuth (beta) offers Linked billing, in which a customer's Claude organization pays for requests that your app makes. A connection is the record that ties that organization to the customer's user profile in your organization. Unlinking ends a connection, and from then on new requests that bill the customer stop until your app exchanges the code of a new approval.

The Claude Console has two **Unlink** controls, and they differ in reach. On an app's **Overview** tab, the **Linked customers** list has **Unlink** in each customer's row menu, and it ends the connection to that one app. On the User profiles page, **Unlink** appears in a profile's row menu and at the top right of the profile's own page. That version ends the profile's connections to every app you have, test apps included.

A back end can instead send a revocation request to `https://auth.claude.com/v1/oauth/revoke`, authenticated with the app's client authentication. The request identifies its target with one of two fields. `connection_id` ends exactly one connection and is the right choice whenever you have the ID. `user_profile_id`, sent in its place, ends all of your app's connections on that profile, even one that the customer created after you saved your IDs.

The route also decides whether Anthropic notifies the customer. An unlink from your back end, through either `auth.claude.com` or the Claude API, makes Anthropic email the customer's Admin and Billing members. An unlink in the Console triggers no email. Because Anthropic doesn't guarantee that an email is sent or delivered, you tell the customer yourself in every case.